**Decision guide: which advisor prompt fits your executor?**

The advisor tool, in beta on the Claude Messages API (header `advisor-tool-2026-03-01`), pairs an executor model that does the task with a stronger advisor model that it can consult. Your system prompt influences how often that consult happens. Anthropic offers standard suggested blocks (timing guidance plus advice-handling guidance), an alternative block for Haiku, and a short checkpoint for Opus.

*Is the executor Claude Haiku 4.5, doing mostly coding or write tasks?* Swap the standard timing and advice blocks out and put the alternative Haiku block in their place.

*Is it Claude Haiku 4.5 with coding mixed with plenty of lookup or retrieval?* Keep the standard blocks. A close variant of the alternative block lowered accuracy by roughly 4 percentage points against the built-in default on an internal browse-comprehension benchmark (n = 1,266). If your application already computes a signal for workload type, you can use it to apply the alternative block only to coding requests.

*Is the executor an Opus model, such as `claude-opus-5-6`, and you have seen no problem?* Add no Opus checkpoint. Opus executors typically reach a suitable advisor call rate with no extra prompting.

*Is it an Opus model that you have watched skip useful consults?* This is the one situation for the Opus checkpoint. The evidence you need is tasks where the executor went without the advisor and a consult would have helped. Without that observation, leave the checkpoint out, since it is not meant to be a default part of the system prompt.